`sweep.mjs` performs the sweep, the pass that reads the contracts, in the Contract Reasoning skill of Anthropic's experimental Claude for Healthcare plugin. It runs one toolless `claude -p` extraction per document. The rows it produces are verified through the engine (the skill's local MCP server) exactly like rows written by reader agents, so a quote that isn't verbatim in the document is refused at insert. Each extraction session is spawned with every tool disabled:

```
--disallowed-tools "*"
```